`contentBlock.text().stream()` is the expression that picks text blocks out of a response in the Claude Java SDK. For structured outputs with a raw JSON schema, where Claude's reply follows that schema, it is used inside `flatMap` on the response's content stream. `findFirst().orElseThrow().text()` then yields the JSON string, which Jackson's `ObjectMapper` reads into a `JsonNode`. Below, `createParams` is a `MessageCreateParams` whose `outputConfig` holds the schema.

```java
String json = client.messages().create(createParams).content().stream()
    .flatMap(contentBlock -> contentBlock.text().stream())
    .findFirst()
    .orElseThrow()
    .text();

JsonNode contact = new ObjectMapper().readTree(json);
```